Create RBAC Group (`POST /v1/organizations/rbac_groups`), a beta Claude API endpoint for Claude Enterprise organizations only, has an example HTTP 200 response with seven fields: `id`, `created_at`, `name`, `role_ids`, `source_type`, `type` and `updated_at`. The `type` field reads `"rbac_group"`. The example in full:

```json
{
  "id": "rbac_group_012rppKaSVsmTo6NqRDXQXNF",
  "created_at": "2024-10-30T23:58:27.427722Z",
  "name": "Engineering",
  "role_ids": [
    "rbac_role_016J8xVtKpDq3Wy9ZmN2hR4s"
  ],
  "source_type": "direct",
  "type": "rbac_group",
  "updated_at": "2024-10-30T23:58:27.427722Z"
}
```